**Q: I'm adding a "revert" button to our internal memory viewer. What should it call behind the scenes?**

It needs two calls, because Claude Managed Agents memory stores (beta) have no dedicated restore endpoint. First retrieve the memory version (the `memver_...` snapshot) that the user picked, then write its `content` back. In Python, for a memory that still exists:

```python
version = client.beta.memory_stores.memory_versions.retrieve(
    version_id,
    memory_store_id=store.id,
)
client.beta.memory_stores.memories.update(
    mem.id,
    memory_store_id=store.id,
    content=version.content,
)
```

When the memory has been deleted, call `client.beta.memory_stores.memories.create()` in the second step, passing a `path` and that content. The rollback only works while the wanted version is still retained. Versions might be deleted 30 days after they're written, apart from a live memory's recent versions, which are always kept.